**Q: A teammate archived a Claude API key by accident, and another one of ours expired over the weekend. I figured the enable call undoes both of those. Right?**

No, it undoes neither. An archived Claude API key can't be turned back on, and the same is true of an expired one. The Enable API Key endpoint in the beta organization API, `POST /v1/organizations/api_keys/{api_key_id}/enable`, is meant for keys that are disabled. For such a key, the call sets `status` to `active`.

Disabling is therefore the reversible state, while archiving and expiry are not reversible. One further exception applies even among disabled keys: a disabled Admin API key can be turned back on only in the Console.